**Remote Control login messages changed in Claude Code v2.1.224 and v2.1.225**

`OAuth token refresh failed — run /login to re-authenticate`, one of Claude Code's Remote Control login errors, read `OAuth token refresh failed — re-authenticate, then re-enable Remote Control` before v2.1.224. Likewise, `JWT refresh failed: no OAuth token — run /login` read `no OAuth token available for recovery (code <N>)` before that version. Three other Remote Control messages were added in v2.1.225: `Claude.ai login expired`, `Claude.ai login was rejected`, and `OAuth token unavailable`.